**Q: My agent makes six Claude API calls in a tool loop with `max_tokens` at 4,000. Is 4,000 shared across the loop, and does reasoning eat into it?**

It isn't shared: every request in a tool loop gets its own limit, so each of your six calls has 4,000 tokens available. Within one call, thinking and answer text draw from that single allowance, and Claude won't write beyond it. If thinking uses 3,000 tokens, 1,000 remain for the text.

Server tools are the case to watch when you monitor usage. A request that includes them can call the model more than once, so the `usage.output_tokens` value in its response can exceed the `max_tokens` you sent.